**Q: Do dependency entries have to be objects, or can I just write a name?**

A string works. In a Claude Code plugin's `dependencies` array, a string entry takes one of two forms: the plugin name on its own, like `"audit-logger"`, or `"name@marketplace"`, which resolves the plugin in another marketplace.

```json
"dependencies": [
  "secrets-vault",
  "audit-logger@your-shared-marketplace"
]
```

Keep two things in mind. A bare string accepts any version of the dependency, so switch to the object form if you need a version constraint. And a dependency in another marketplace is subject to Claude Code's cross-marketplace allowlist, so naming the marketplace doesn't guarantee that the dependency gets installed.